**`secs`, `call_secs` and `call_first_token_secs` in the Claude Cookbooks latency files**

`secs` and `call_secs` in the Claude Cookbooks files `sweep.jsonl` and `baseline.jsonl` come from the service's own timing of each request. A step that only the test harness adds is subtracted, and a fixed 0.13 seconds per call is added to stand for the network. `call_first_token_secs` is also service timing: it is the time to a model call's first generated token, with thinking included, plus the same fixed 0.13 seconds.